**One more address for bridged features**

Listing the address used for `claude.ai` and `api.anthropic.com` may not be enough for Remote Tools, Cowork, Claude in Chrome, or work across apps in the Office add-ins. Those features use a separate host, `bridge.claudeusercontent.com`, and a proxy might route it out through another address. In that case the extra address needs its own place on the Claude Enterprise organization's IP allowlist, which is a beta feature.